Overnight, an online seed merchant rewrites thousands of product pages in one bulk submission. The developer copied the tool list from the shop's live chat assistant, and by morning every item showed `errored`.

The live assistant uses async tools on the Claude Messages API, so its `tools` include the wait tool, and its slow image tool is answered with a `tool_result` whose `status` is `"running"`. Batch processing isn't available with async tools. In a batch, a request that has the wait tool or a tool result `status` ends with an `errored` result.

For the overnight job, remove the wait tool from `tools` and send only ordinary results with no `status`. Work that has to keep Claude busy while a slow tool runs belongs in regular Messages requests outside a batch.